Append-only history is the rule for code that builds the `messages` array itself for Claude Fable 5.2, whose thinking blocks become invalid when earlier content changes. Freeze `system` and `tools` for the session. Change instructions or tools with mid-conversation system messages, on platforms where they're available, and trim context with server-side compaction or context editing. Nothing needs to change if Claude Code, claude.ai, Claude Managed Agents, or the Claude Agent SDK manages the conversation history.